Claude in Chrome (available to all paid plan users) can log sales calls from a prompt that lists the steps and closes with a review instruction. With Google Calendar and Salesforce logged in, a sample prompt reads:

```
Log my calls from today in Salesforce.

Steps:

  1. Go to my Google Calendar and find today's external meetings (skip internal)
  2. For each meeting, look up the attendees in Salesforce
  3. Create an activity log for each call—I'll provide a quick summary of what was discussed
  4. Format each log with next steps included

Do not submit. Show me everything for review before saving to Salesforce.
```